The `organization_id` query parameter on the Claude API's Get Connector Request Block endpoint, which selects a child organization for keys created for all of a parent's linked organizations, has two failure statuses. A value that is neither a UUID nor an `org_`-prefixed ID returns a 400. An organization that is not a child of the key's parent, or where the Connectors API is not available, returns a 404. That API is in beta for Claude Enterprise organizations only, excluding Claude Platform (Claude Console) organizations and organizations with HIPAA readiness enabled.